`user.message` comes with no fixed reply time while the agent's scripts are open in a Claude Managed Agents session with async tools (beta). The agent can read the message and answer before those scripts end, or it can get to the message later. Its answer might wait until a script gives output. If the response that holds the answer also starts a script or a wait, the client might never receive that answer as an `agent.message` event.